Guessing has become the method at a translation agency. Its delivery tool hands clients finished documents made by Claude, and each time someone requests a new format, a developer types a plausible identifier into a test request to see whether Claude Platform has ready-made support for it.

One call answers the question directly. The ready-made support is Agent Skills: task-specific instructions and files that Claude loads when relevant, including Anthropic's pre-built `pptx`, `xlsx`, `pdf` and `docx` skills. The available ones are listed here:

```
GET /v1/skills
```

The request needs no beta header. After choosing from the list, the developer puts the skill's ID in the `skill_id` field of an entry in `container.skills` on a Messages API request, and includes the `code_execution_20260521` tool in `tools`, since skills execute via code execution. That request is a plain `client.messages.create(...)` in Python, also without a beta header.